To get a denied request allowed in an NVIDIA OpenShell sandbox, an agent asks for the smallest policy change it can. The proposal, kept as narrow as possible, goes to `http://policy.local/v1/proposals`. Having submitted it, the agent waits on `/v1/proposals/{chunk_id}/wait?timeout=300`. These two steps, submitting and then waiting, are prescribed by the skill `openshell-policy-advisor` for cases where the user's task still needs a request that failed with `policy_denied`.